Twelve to 24 months is how long most private equity value creation takes to appear in a company's financials, according to a Claude skill that Anthropic publishes, and plans should therefore be realistic about timing. The same guidance credits quick wins with building momentum and credibility while cautioning against leaning so hard on cost cuts that growth suffers. Both points are among the important notes of value-creation-plan in the anthropics/financial-services GitHub repository.